**Q: A colleague said OKX-Global-ATK-Simple has five tools just for the earn products. Is that count right, and what are they called?**

Your colleague counted correctly. The Claude marketplace listing for OKX-Global-ATK-Simple, a plugin with a read-only connector to the OKX crypto exchange, shows five tools with the `earn_` prefix:

- `earn_get_fixed_order_list`
- `earn_get_flash_earn_projects`
- `earn_get_lending_history`
- `earn_get_lending_rate_history`
- `earn_get_savings_balance`

For context, the listing describes OKX's earn offerings as flexible savings, on-chain staking and lending. Right after those five, the tool list includes one more entry, `event_browse`, which doesn't carry the `earn_` prefix.